The developer of an online marketplace's audit dashboard is writing negative tests. One test strips the user profile ID from an Anthropic access event, another injects a fake one, and a third edits it. He wants to know whether each tampered event should be caught.

All three should fail. In the Access Transparency transparency log, a beta feature for eligible customers on the Claude Compliance API, each event is hashed as a leaf, and leaf version `0x02` includes the optional field `user_profile_id`. If an optional field is removed from, added to, or changed in the served event, that event fails verification on any verifier that rebuilds a leaf version containing the field. This holds whichever leaf the log actually stores.

The condition concerns the verifier: it must rebuild a version that has the field. His test suite should therefore run against code that implements `0x02`, the version containing `user_profile_id`.